**Collecting OpenTelemetry events for tool calls made by code in Claude Code**

Teams that enable OpenTelemetry events and metrics get events from every tool call that code makes in Code Mode, a combination that Claude Code 2.1.329 added on November 19, 2026. With tracing enabled, the mode stays off. Turning off telemetry, nonessential traffic or feature flags no longer prevented it from starting after that release, so an administrator who wants Code Mode kept off does that through managed settings.